**Anrok plugin: filing tools**

The Anrok plugin, listed in the Claude marketplace for reading and updating Anrok tax data, includes four tools for filings:

- `list_filings`
- `get_filing_summary`
- `list_filing_remittances`
- `list_filing_transaction_ids`

Three of these names begin with `list_` and one begins with `get_`. Filings are one of the six kinds of data that the plugin's listing says can be read after connecting Anrok, alongside transactions, nexus status, customers, exemption certificates and product mappings.